# Briefing: Zoom RTMS for webinars

**Subject.** What a team needs to know before using Zoom Realtime Media Streams (RTMS) with webinars, according to the RTMS quickstart in the Zoom plugin for Claude.

**Main limitation.** Panelists have full audio and video streams. Attendee streams may not be available individually, so a design should not assume a separate stream for each attendee.

**App type.** Webinars use the same kind of app as meetings. A developer creates it at marketplace.zoom.us through Develop → Build App, selects General App → User-Managed, and switches on Enable Event Subscription under Features → Access.

**Events.** Searching the events for "rtms" shows the endpoints to add. The quickstart's list starts with `meeting.rtms_started` and `meeting.rtms_stopped`. An app that handles webinars adds two more:

- `webinar.rtms_started`
- `webinar.rtms_stopped`

**Scopes.** Each meeting scope has a webinar counterpart, which is added when webinars are used:

| Media | Meeting scope | Webinar scope |
|---|---|---|
| Audio | `meeting:read:meeting_audio` | `webinar:read:webinar_audio` |
| Video | `meeting:read:meeting_video` | `webinar:read:webinar_video` |
| Transcript | `meeting:read:meeting_transcript` | `webinar:read:webinar_transcript` |
| Chat | `meeting:read:meeting_chat` | `webinar:read:webinar_chat` |

**Starting the stream.** RTMS has to be started for every webinar. Four methods exist, the same four that meetings have: the Zoom client, the REST API, the Zoom App SDK, and autostart, which is configured in zoom.us settings. The webhook event that corresponds to a webinar's start is `webinar.rtms_started`.